A Vercel preview, a project from Lovable or v0, a Claude artifact, or any other URL can each be put up for comment with one Claude marketplace plugin. That plugin is dot., listed on claude.com as "leaveadot", and its listing states that it "Works with Claude artifacts, Vercel previews, Lovable, v0, or any URL." Feedback on those pages is gathered through a review link that Claude creates for sharing.